A sales director starts each Monday unsure what needs deciding first, while what customers tell her reps seldom reaches product or marketing. She wonders what a peer gained from having an AI read across all the calls.

Franz-Josef Schrepf, Head of Enterprise Revenue and Partnerships at the AI video clipping platform OpusClip, said that Claude feeds back the top 10 decisions he needs to make each week. He described the effect this way: "Suddenly the dots between sales, product, marketing, and CS connected themselves." CS here means customer success.

The team's weekly revenue report is built with Claude Code. Parallel subagents summarize each external call transcript, and a second session combines those summaries with HubSpot data, Linear data and internal call transcripts into an eight-section executive brief. The process takes about 15 minutes.